Clearing an organization's default Claude Code managed settings is done by sending `null`, through the same request that sets or replaces them. That request is Update RBAC Group Default Claude Code Managed Settings, part of the beta Claude Code Managed Settings API:

```
POST /v1/organizations/claude_code/managed_settings/rbac_group_default
```

A `GET` on this path reads the defaults, which are what members outside every group in `rbac_group_order` receive in `rbac_groups` mode.